After every customer call, a solar-panel installer's sales reps tell an assistant what to log. Built on Claude Sonnet 5.5, it explains what it is about to do, updates the contact, the deal stage and the reminder one at a time, and then recaps everything. The reps want the record saved and a one-line confirmation.

The Messages API's `effort` parameter, which controls how many tokens Claude spends on a response, fits this problem. It governs the tool calls themselves as well as the explanations around them. At lower levels, Claude Sonnet 5.5 tends to make fewer tool calls, combine several operations into one call, act without a preamble and confirm tersely afterwards.

Set a lower level in the request body:

```json
"output_config": {"effort": "low"}
```

These are tendencies, not guarantees, and lower levels give up some capability in exchange for faster, cheaper responses.